**Any `com.anthropic` exceptions to the Apache move?**

*Quick check for our Java license inventory. With the Claude SDK release for API version `2026-10-21`, is only the core library relicensed, or should I treat the whole group the same way?*

Treat the whole group the same way. In the Claude API Java SDK, the move from the MIT License to the Apache License, Version 2.0 covers every `com.anthropic` artifact. It begins with the first version that uses API version `2026-10-21`, which is the major version after v2. Anything you still have on an earlier release remains MIT licensed. Your Java code needs no edits for the license change, so the task is to update the inventory rows for each `com.anthropic` dependency once you upgrade.